You count a `claude-opus-5-6` conversation on the Claude API with `"drop_block"` set, which discards thinking blocks whose preceding content changed, and you want to know which blocks went missing. The answer isn't in the count: discarded blocks are simply absent from the total, with nothing naming them. The record you are looking for is `input_transformations`, and token counting does not return it. A Messages response sent under the beta header `thinking-binding-controls-2026-08-01` does include it, with entries like this one:

```json
{
  "type": "thinking_dropped",
  "path": "messages.1.content.0",
  "reason": "prefix_binding_mismatch"
}
```